Reading meetings, looking up contacts and creating activity records all depend on Claude having access to the two applications involved. That access comes from the user's own logins, so the step to take before asking for sales calls to be logged is signing into Google Calendar and Salesforce in Chrome. Once both are signed in, Claude in Chrome, the browser extension for paid plan users, travels between calendar and CRM on those sessions.